Keeping an AI agent within the financial datasets that a subscription covers is handled on the server in one Claude marketplace listing. Permissions there apply at the level of individual rows, so an agent's automatic discovery and its queries reach authorized datasets only. The vendor claims that institutional-grade license compliance is guaranteed as a result. The vendor is viaNexus, and the listing is viaNexus vAST.